Chain 1 in the Claude for Manufacturing plugin has four gates, points where the chain stops for sign-off. The questions gate comes at step 4, the bid/no-bid gate at step 5, the design gate at step 8, and the release gate at step 11. The plugin's `approval-gates.md` lists them this way and tells skills to give each gate with its step when a user asks where sign-off is needed.